**A one-entry `tools` list that fails at the depth limit in Claude Code**

Adding a second tool to a subagent's `tools` list, or raising the subagent depth limit, fixes one specific launch refusal in Claude Code. It arises when the list has a single entry and the subagent sits at that limit, where Claude Code holds back the listed tool and leaves nothing usable. That tool is `Agent`, and the resulting error is "Agent would be spawned with zero tools".